**Two copies of the same Python ticket classifier in Anthropic's routing guide treat a refusal in opposite ways. Is one of them a bug?**

Both are intentional. A refusal is a Claude API response whose `stop_reason` is `"refusal"`, meaning Claude declined the request. The deployed function raises an error at that point, because a declined response has no complete text from which to parse a summary and an intent label:

```python
if message.stop_reason == "refusal":
    raise RuntimeError("Claude declined to classify this ticket.")
```

The evaluation function has a different job, which is to score a whole set of test tickets. It counts the declined ticket as a wrong classification and returns normally, so a single refusal doesn't end the run:

```python
if message.stop_reason == "refusal":
    return "", "", False, usage
```